**Accepted forms of `<session-id>` in `claude -p --cloud`**

In the Claude Code follow-up command `claude -p "your message" --cloud <session-id>`, the `<session-id>` value identifies the cloud session that receives the message. It can be the bare ID, such as one that looks like `session_...` or `cse_...`. It can also be the session's `claude.ai/code/<id>` URL, with or without the scheme or query string. To copy the ID, hover over the session in the sidebar at claude.ai/code, open its **⋯** menu, and select **Copy > Session ID**.